Reviews on Luis's team arrive as scattered comments, and as release manager he cannot tell serious problems from minor advice. He would like every review laid out the same way.

The code-review skill in Anthropic's Engineering plugin (anthropics/knowledge-work-plugins) has an output template: a markdown report headed "Code Review: [PR title or file]", where PR means pull request. It has five sections. Summary is a 1-2 sentence overview of the changes and overall quality. Critical Issues is a table of file, line, issue and severity. Suggestions is a table of file, line, suggestion and category. What Looks Good lists positive observations, and Verdict closes the report.

The Critical Issues table looks like this:

```markdown
### Critical Issues
| # | File | Line | Issue | Severity |
|---|---|---|---|---|
| 1 | [file] | [line] | [description] | 🔴 Critical |
```

Luis can read that table separately from the suggestions.